One customer types "export" and another types "download"; one says "delete" and another says "remove"; the "dashboard" for some is the "home page" for others. To make a support article findable either way, a writer can include these common synonyms, restate the issue from several angles in the overview, and pick a category and tags that fit the customer's picture of the product. Claude is given these three instructions by `/kb-article`, the knowledge base drafting skill in the customer-support plugin that Anthropic publishes in its knowledge-work-plugins repository.